When a freelance developer named Kwame takes on a client's old web shop, he finds a mix of languages: a PHP back end, some Ruby scripts, SQL queries, a newer front end in .tsx files, and shell scripts that run deployments. He wonders whether Claude handles only the popular languages or the whole pile.

Anthropic's Claude product overview page says Claude can understand code files in "pretty much any programming language". Its examples are Python (.py), JavaScript (.js), TypeScript (.ts), React (.jsx, .tsx), Java, C/C++, Go, Rust, Ruby, PHP, SQL and shell scripts, followed by "etc." Every language in Kwame's project appears by name, with the .tsx files covered under React. The same page points people who want to do coding work to Claude Code.